The microsoft-ads-account-audit skill, part of the Microsoft Ads Optimizer plugin by Automations.app, audits Microsoft Advertising (Bing Ads) accounts. It also diagnoses material changes in pay-per-click (PPC) performance, and it does so across four campaign types: Search, Shopping, Performance Max and Audience.